After a merger, a solar installer's quoting agent may move from the Claude API to whichever cloud account the new parent company prefers. The agent rethinks its panel layout after each roof survey lookup, and the developer wants to know whether the move puts that behavior at risk.

That behavior is interleaved thinking, Claude's reasoning between tool calls, and it has stable availability on seven platforms:

- Claude API
- Amazon Bedrock
- Amazon Bedrock (bedrock-runtime)
- Claude Platform on AWS
- Claude Models on Google Cloud (Anthropic managed)
- Claude Models on Google Cloud (Google managed)
- Microsoft Foundry

One exception applies on all seven: Claude Opus 4.5 and Claude Haiku 4.5 interleave only with the deprecated extended thinking and the beta, whose header is `interleaved-thinking-2025-05-14`. Changing platforms doesn't remove that requirement for either model.